"Era Online: Resurrecting a 1999 MMORPG with Claude Code", a Code w/ Claude 2026 session, presents a lesson about the order of work: front-loading context-building makes Claude "dramatically more effective downstream." Front-loading here means putting the work of understanding at the start. In the Era Online project, Claude explored the original Visual Basic 6 game and built its own tools before the port to a modern stack.